An auction house wants its lot-cataloguing agents on a server it operates, and the engineer drafting the proposal has to answer how appraisers and back-office scripts will prove who they are. The product is self-hosted Claude Managed Agents, and access to it is requested through the company's Anthropic account team.

The proposal can list two credentials. A fresh server accepts only one, a shared key called the server API key. The second becomes available after single sign-on is configured: each person or service may then present a token from the company's OpenID Connect (OIDC) identity provider, and the server assigns that caller a role from the groups in the token. Adding the second credential doesn't retire the first, because the server API key continues to work as an administrator credential.